**Keeping PR Steward off your draft pull requests**

Claude Code's PR Steward agent can reach your GitHub draft pull requests in two situations. One is a repository where an Owner chose to include drafts. The other is a repository that an Owner set to **Manual**, once someone requests PR Steward on the draft. A single personal toggle covers both: leave it on to allow the work, or turn it off to block those starts. Select **Customize** under **PR Steward** in claude.ai's **Settings > Code** and look for **Include your draft PRs**.